**Security wants every Claude Platform on AWS permission scoped to workspace ARNs. Will rate limit increase requests still work that way? Is any AWS managed policy enough?**

They won't. `aws-external-anthropic:ListAccountRateLimitIncreaseRequests` and `aws-external-anthropic:CreateAccountRateLimitIncreaseRequest`, the actions behind the Claude Console's **Request higher limits** form, are account-scoped. Each must be allowed by a statement whose resource is:

```text
"Resource": "*"
```

A statement that names workspace ARNs leaves both ungranted, even when its actions use a `List*` or `Create*` wildcard.

As for managed policies, `AnthropicFullAccess` includes both actions. Don't assume that of the rest. For any other policy, whether AWS managed or your own, read the policy document and confirm that a `"Resource": "*"` statement allows each action.